**Running Claude Code Action v1.0 on Google Vertex AI or AWS Bedrock**

Teams that reach Claude through a cloud provider configure two things in Claude Code Action v1.0: a provider switch and a model ID given through `claude_args`. For Google Vertex AI, the migration guide shows an ID with an `@` before the date:

```yaml
- uses: anthropics/claude-code-action@v1
  with:
    use_vertex: "true"
    claude_args: |
      --model claude-4-0-sonnet@20250805
```

On AWS Bedrock, the guide's example flag is `--model anthropic.claude-4-0-sonnet-20250805-v1:0`. The switch for that provider is `use_bedrock: "true"`, the counterpart of `use_vertex: "true"`.